**The `failed` task status in SEP-2663**

`failed` is the status that a task enters when its underlying request encounters a JSON-RPC protocol error during execution, according to SEP-2663, the Model Context Protocol's Tasks Extension proposal (created 2026-04-27). A task is an asynchronous handle that the client polls with `tasks/get`. For a failed task, the `tasks/get` response MUST include an `error` field holding the JSON-RPC error, and it SHOULD include a `statusMessage` field with diagnostic information about the failure. The SEP is Final and kept as a historical record; consult the current specification for authoritative requirements.